# How to move Claude Code users from Max or Ultra to a Team plan

These steps are for developers who sign in to Claude Code with claude.ai accounts and are leaving individual Max or Ultra subscriptions for a Team organization. Several features change state in the move.

1. **Ask the Owner about Remote Control and computer use in the CLI.** Both are simply available on Pro, Max and Ultra. On Team, and on Enterprise too, they are Owner-enabled, so the organization's Owner has to enable them.

2. **Ask an admin about Channels and Skills from MCP servers.** These are Admin-enabled on Team and Enterprise, which means they stay off until an organization admin switches them on. Pro, Max and Ultra subscribers have them without that step.

3. **Assign Premium seats to people who run `/big-bets`.** Max and Ultra both include the command, but on Team it comes only with a Premium seat. It is absent from Pro and from Enterprise.

4. **Find any workflow that relies on MCP events.** That feature is limited to Pro, Max and Ultra. Neither Team nor Enterprise offers it, and it is marked unavailable there, not Admin-enabled, so those workflows need another design.

5. **Plan for what the team gains.** Code Review, PR Steward and Claude Approvals become available. They belong to Team and Enterprise only, so nobody had them on Pro, Max or Ultra.

A developer who authenticates with an Anthropic Console API key or through a cloud provider is outside this checklist, because plan availability applies only to the claude.ai sign-in.